One policy, with a named owner and a written source of truth, is all the infrastructure Anthropic's AI-native SDLC playbook asks for before a team encodes institutional knowledge for Claude. A CLAUDE.md context file is helpful but not a prerequisite. The recommended candidate is something applied unevenly at present, whether a brand rule, an API design convention or a security standard. Working from the owner's authoritative text and with Claude's assistance, an engineer turns that policy into the team's first skill, a folder whose `SKILL.md` says when it triggers and what to do.